A small studio making a screenwriting tool ports its subagent viewer to a hand-rolled HTTP client, and every attempt to follow the dialogue-polishing subagent comes back as a 404. The developer suspects that the thread has vanished.

On a Claude Managed Agents stream URL, a 404 means the path is wrong, an ID is wrong, or the request carries no managed-agents beta header at all. The header case is easy to miss: the session thread endpoints are beta-gated, so without the header they don't exist. Three checks cover it:

1. Send the beta header `managed-agents-2026-04-01` on the request.
2. Confirm the session ID and thread ID, listing threads with `GET /v1/sessions/{session_id}/threads`.
3. Use the path `GET /v1/sessions/{session_id}/threads/{thread_id}/stream`. The `/events/stream` suffix exists only at the session level, so `/threads/{thread_id}/events/stream` is not an endpoint.